`environment_variable` is a vault credential type in Claude Managed Agents (beta), keyed by `secret_name`, which is the name of the environment variable. The sandbox holds only an opaque placeholder. When the agent makes an outbound request, the real secret replaces the placeholder at egress, so the agent never sees the value. The type fits CLIs, SDKs and direct API calls that authenticate through an environment variable, provided the client sends the secret verbatim in the outbound request.